**Q: With Claude's MCP connector, can I set one baseline for a whole server's tools and then tweak a single tool?**

Yes. The MCP connector (beta, Messages API) configures a remote Model Context Protocol server's tools through an `mcp_toolset` entry in `tools`, and that entry has two optional objects for this purpose. `default_config` is the baseline that applies to every tool in the set. `configs` holds the exceptions: each key is a tool name, and each value is a configuration object that overrides the baseline for that tool.

```json
{
  "type": "mcp_toolset",
  "mcp_server_name": "example-mcp",
  "default_config": {
    "enabled": true,
    "defer_loading": false
  },
  "configs": {
    "specific_tool_name": {
      "enabled": true,
      "defer_loading": true
    }
  }
}
```

Here only `specific_tool_name` has `defer_loading: true`, which means its description isn't sent to the model at first.